An empty console result in the Claude Messages API browser toolset is not proof of no traffic when the tab existed before the driver attached to it. The reason lies in the window covered: only output gathered after the attach and after the previous read is returned. Warnings, errors and log entries from that window come back with each entry on its own line. The tool that retrieves them is `read_console`.

```
BrowserReadConsoleInput
  tab_id: optional string or null
```